**Q: I manage Windows machines, and our Claude Code managed settings file sits in ProgramData. After an update it seems to be ignored. What happened?**

You most likely ran into a breaking change in Claude Code 2.1.75 (March 13, 2026). That release removed the deprecated fallback location for managed settings on Windows:

```
C:\ProgramData\ClaudeCode\managed-settings.json
```

Administrators were directed to use this path instead:

```
C:\Program Files\ClaudeCode\managed-settings.json
```

The filename, `managed-settings.json`, stayed the same, and only the parent location differs. Move the file to the Program Files path, and update any deployment scripts that still write to ProgramData. Running `claude --version` on an affected machine tells you whether it has reached 2.1.75.